A team lead on an Enterprise plan sees two numbers at the bottom of his usage screen and wonders whether pressing the key will handle every suggestion listed. The hint belongs to the fix shortcut in Claude Code `/usage`, which needs v2.1.305 or later and acts on the recommendation rows of the plan breakdown shown on Pro, Max, Ultra, Team, and Enterprise plans.

In `f to fix 2 of 3`, the 2 is the number of rows Claude Code will act on when he presses `f`, and the 3 is the number of rows on screen, so one row is left for him. On another day the footer reads `f to fix both`. A hint without `of` tells him that Claude Code will act on all the rows shown.